The completion badge for AI Fluency for Builders, a course on Claude Academy, is added to a learner's account once that learner passes the course's final quiz. Passing means scoring 80% or higher on the quiz's 8 questions. After the badge has been added, the account is where the learner can see it and share a verifiable link.